**We run Better Stack Collector. Does the Better Stack plugin for Claude ship ready-made queries for host and container metrics?**

It does, in the collector-queries skill. The plugin's Claude marketplace listing calls the contents "proven metrics queries" for Better Stack Collector sources, which are the ones whose Platform in the source tool is "Collector". At the host level, the queries use the `node_*` metrics. For containers and services, they use the `container_resources_*` metrics, broken out per container and per service. The word "proven" is the listing's own description of those queries.